Wei, a private equity associate, has just added the financial services marketplace to Cowork. He is about to install only the private equity plugin, since that is his job title, and skip everything else.

He should start with the financial analysis plugin instead. It is the core of Anthropic's financial services set, and the other plugins use its shared tools and data connectors. It includes all the shared MCP connectors, which link Cowork to third-party financial data providers. It is also useful to him directly: it builds comparable company analyses, DCF (discounted cash flow) models, LBO (leveraged buyout) models, and 3-statement financials. Once financial analysis is installed, Wei adds private equity on top. A connector may require a separate subscription or API key from its provider, and a qualified professional should review AI-generated analysis before it informs a decision.